**A conversation about using Claude for case law research**

An attorney and a developer at the same firm met to discuss a research assistant built on Claude.

"What would it do with my research pile?" the attorney asked.

The developer explained that Claude can quickly analyze large volumes of case law, statutes and legal commentary. From that material it can identify relevant precedents, draw out the key legal principles and summarize complex arguments. "The aim is that you spend your time on higher-level analysis and strategy."

"Is research the only use?"

"No. Claude can also summarize legal documents and extract key information from them, so it can streamline contract review, litigation prep and regulatory work too."

The attorney raised a concern. "I can't rely on a legal point that I can't trace."

"We can prompt Claude to give accurate citations for all the legal points it references," the developer said. "Then you can review the summary and verify it." The attorney agreed that this was essential, since proper attribution and citation are crucial to a legal summary's credibility and to its compliance with legal standards.

They then turned to how the output would be assessed. The developer proposed two criteria that sound alike but test different things. Factual correctness is about the document: the summary must accurately represent its facts, legal concepts and key points. Legal precision is about language and authority: the terminology, and any references to statutes, case law or regulations, must be correct and aligned with legal standards.

"So reversing who won an appeal fails the first," the attorney said, "and using the wrong legal term fails the second."

The developer confirmed it and added both to the evaluation plan.